**Q: Plugin analytics grouped by product: which products show up?**

Three values are possible. When you group plugin activity in the Claude organization Analytics API with `group_by[]=product`, the product values on that endpoint are limited to `cowork`, `claude_code` and `chat_cowork_unified`. Each resulting `AnalyticsPluginActivity` row, which holds a plugin's install and invocation activity for a given day, is then one (plugin, product) cut. The row's flat `product` key holds one of those three values, and the counts cover only that cut. This list of three is stated for the plugin activity endpoint specifically.